The release notes are where updates to Claude API beta features are published. Betas are the experimental features enabled with the `anthropic-beta` header, and they may have breaking changes with notice, or be deprecated or removed. Anthropic support is a separate resource with a different purpose: it provides help with production issues and is reached at https://support.claude.com/.